`scv.pp.filter_and_normalize` is the first preprocessing call in the veloVI reference of the scvi-tools skill in Anthropic's bio-research plugin, with `scv` standing for scvelo. It filters and normalizes the data using `min_shared_counts=20` and `n_top_genes=2000`. The second call, `scv.pp.moments`, computes moments for comparison with scVelo, using `n_pcs=30` and `n_neighbors=30`.

```python
scv.pp.filter_and_normalize(
    adata,
    min_shared_counts=20,
    n_top_genes=2000
)

scv.pp.moments(adata, n_pcs=30, n_neighbors=30)
```